facebook-ads-creative-copy is the drafting skill in Facebook Ads Optimizer - Automations.app, a plugin listed in the Claude marketplace. It writes evidence-based Facebook and Instagram ads, along with primary text, headlines, descriptions and briefs. The listing says to use it for Meta ads, Reels, Stories and creative iterations.